**When Claude Tag is switched off**

Claude Tag can be turned off for a single Slack channel, for the workspace containing it, or for the whole organization. In any of those cases, someone who mentions `@Claude` sees "Claude is disabled in this channel". A different notice begins "Claude is off in channels shared across your Slack workspaces". Both call for the Claude admin, who runs the organization's claude.ai account and is often not the Slack administrator.